A software engineer building an AI pipeline worries that nothing checks the model's output before it ships, and wants an example of how a team arranged its checks. Tekton, the first-place project at Anthropic's June 2026 Claude Opus 4.8 Build Day hackathon, reconstructs historic buildings in 3D, and its verification ran entirely on Claude Opus 4.8. Independent verifier sub-agents, separate agents assigned to checking, graded each reconstruction in isolated context windows. Self-correction loops then rechecked the placement of components until all 20 tests passed. The yardstick was external: every build was measured against the historical record and its citations, so that the finished model follows the documented rules of how the structure was originally built.